Two fields carry the deleted key's ID when the Claude API's beta organization endpoint Delete External Key succeeds, and their values are always identical, for example `ekey_01AbCdEfGhIjKlMnOpQrStUv` in both. Only one of them is current. Read `external_key_id`; the shorter field, `id`, is marked deprecated and adds nothing that `external_key_id` does not already provide.